"What steps trigger it? How much does it hurt the business?" Mei, a support specialist at an invoicing startup, gets these questions back from the developers whenever she forwards a bug report. Today a customer's exports keep failing, and she wants the handoff to be complete the first time.

Handing an issue to another team is called escalation. When an issue needs engineering or product attention, the Customer Support plugin for Claude packages the escalation with three things: full context, reproduction steps (the actions that make the problem happen again) and business impact. These cover the questions that Mei's developers keep asking. The command is `/escalate`, which builds escalation briefs. Mei uses `/escalate` on the export failure to produce a brief that she can pass to engineering.